**Null `budget` syntax in Go, Java, C#, Rust and PHP**

`"budget": null` clears the budget on a Claude Managed Agents (beta) deployment, the hard spend cap that is copied onto each session the deployment starts. Five SDKs express that null in their own way:

- Go: `Budget: param.NullStruct[anthropic.BetaManagedAgentsBudgetLimitParam]()`
- Java: `.budget(Optional.empty())`
- C#: `Budget = null`
- Rust: `.budget(Nullable::Null)`
- PHP: `requestOptions: ['extraBodyParams' => ['budget' => null]]`

A deployment cleared this way can have a budget set again later, which a session cannot after its own budget is removed.